At a networking event, an app seats attendees by discussion theme. Claude Mythos 5.1 picks a theme from this structured outputs schema, and an exact-match lookup finds the table:

```json
{
  "type": "string",
  "enum": ["Conversation Topic 1", "Conversation Topic 2", "Conversation topic 3"]
}
```

Some attendees bound for the third table get no seat. On Claude 5.5 and earlier models, the output might be `"Conversation Topic 3"` with a capital T, a string that the enum doesn't contain. The response completes normally, without an error or a special `stop_reason`.

The lookup should ignore case, as this Python does:

```python
topics = ["Conversation Topic 1", "Conversation Topic 2", "Conversation topic 3"]
by_lower = {t.lower(): t for t in topics}
topic = by_lower["Conversation Topic 3".lower()]
```

Schemas for these models should also avoid enum values that differ only in capitalization.